Switching off some computer use or browser use members and switching off all of them are done differently in the Claude Messages API. To drop them all, leave the toolset entry out of `tools`, because disabling every member is rejected. To drop some, disable them individually, which takes them out of the tools Claude receives; answer any call that names one anyway with an error `tool_result`. The per-member switch is `enabled`, inside the toolset's `configs`.